**Practice problems: measuring cost changes in a Claude app**

Each problem concerns an eval-driven search for a cheaper configuration of a Claude-powered app.

**Problem 1.** The app has a high cache rate, and two reports on the same run show different costs. Why?

*Solution.* The Claude API bills cached input below the fresh-input price, so cache-adjusted accounting and flat accounting separate quickly as the cache rate rises. Arithmetic with the rate card, done on paper before spending, can also exclude whole configurations with zero eval runs.

**Problem 2.** The search tunes a generated wiki that the app consults. After an edit and a rebuild, the score moves. Is the edit responsible?

*Solution.* That cannot be said yet. The wiki is a stochastic generation, so its builds vary. A no-change rebuild control, meaning a rebuild with nothing edited, must measure that build variance before any edit is judged.

**Problem 3.** One case has failed in every round despite repeated prompt rewrites. What comes next?

*Solution.* Audit the grader before doing more prompt work on that case. Grader faults can be large: in one measured case, re-grading shrank a claimed +9-point win to +3.

**Problem 4.** A difficulty router, which picks a model according to predicted difficulty, is evaluated on the hardest cases and saves nothing. Is routing useless?

*Solution.* The test defeated the router. On a hard subset everything goes to the big model, and the routing overhead is paid for nothing. Savings exist only on the full traffic distribution, and they stay paper-only until the predictor itself is tested.